**`OTEL_EXPORTER_OTLP_ENDPOINT` in Claude Code managed settings**

`OTEL_EXPORTER_OTLP_ENDPOINT` names the OpenTelemetry collector for all of Claude Code's telemetry signals, such as metrics and logs. When an administrator sets it in managed settings, Claude Code v2.1.217 or later removes every per-signal endpoint that a developer set, for example `OTEL_EXPORTER_OTLP_LOGS_ENDPOINT`.

```json
{
  "env": {
    "OTEL_EXPORTER_OTLP_ENDPOINT": "https://collector.example.com:4317"
  }
}
```

Developers then can't aim one signal at another collector, and the administrator doesn't have to add the per-signal endpoint variables as well. Terminal sessions that export to the Enterprise Admin Console's collector keep exporting there even when this variable is in managed settings.